Three questions come up when you restructure configuration for the Anthropic Terraform provider and want nothing archived. How do you give a resource a new address? Write a `moved` block, as long as the resource type stays the same. How do you stop managing a resource? Use a `removed` block that contains `lifecycle { destroy = false }`. How do you shield a resource that a mistaken plan must never archive? Add `lifecycle { prevent_destroy = true }` to it.